Keeping a custom Zoom meeting layout in sync across several participants is handled by putting one person in charge: the host decides the arrangement, and each change is sent out to everyone through the backend that the app developer runs. For that broadcast in Layers API immersive mode (the Zoom Apps SDK mode that takes over the whole meeting video area), the example in the Zoom plugin from anthropics/knowledge-work-plugins names Socket.io.